**The hold rule for `wait` in two conditions**

A `wait` call in async tools (Claude Messages API) is held, meaning left unanswered for a while, only when both of these are true:

- At least one tool call is still running, so a result can arrive.
- `wait` is the only tool that the response calls.

When either condition fails, the application doesn't hold the call and answers it in the next `user` message. A running call is one that was answered with `status: "running"` and hasn't ended yet.